# Decision Guide: Which Attribution Model to Use

An attribution model is a rule for assigning conversion credit to marketing touchpoints. These recommendations come from the performance-report skill in Anthropic's marketing plugin, in the GitHub repository anthropics/knowledge-work-plugins.

**If no model is in place,** start with last touch, which the skill calls the simplest and most actionable. It assigns all of the credit, 100%, to the final interaction before conversion. That reveals final conversion triggers, while awareness and nurture go uncounted.

**If the question is which channels drive awareness and which drive conversion,** compare first touch with last touch. First touch assigns 100% to the opening interaction, so it shows top-of-funnel effectiveness but leaves out nurture and conversion drivers.

**If the company sells B2B and wants a middle ground,** the skill points to the position-based (U-shaped) model as reasonable for most such companies. The first and last touches each take 40%, and the touches between them share 20%. Discovery and conversion are both valued, with the limitation that the weighting is somewhat arbitrary.

**If conversion volume is high,** data-driven attribution becomes an option. It assigns credit algorithmically from conversion patterns, and the skill lists it as the most accurate representation. It needs significant data volume, and it requires high conversion volume to be statistically meaningful.

Three general statements apply to every branch. Multi-touch attribution is better than single-touch. Any model is better than none. No model is perfect, so results should be used "directionally, not as absolute truth."